**Which attestation fields can I mark as required?**

*I had all five added fields down as required in my model for Security posture attestation activities. A reviewer flagged it. Is she right?*

She is. Three fields of an `org_security_control_attestation_updated` activity from the Compliance API's Activity Feed can be absent:

- `status` is absent when the attestation was cleared.
- `previous_status` is absent when `action` is `attested`.
- `review_date` is absent when the attestation was cleared or was saved with no end date.

Handle a missing key and a `null` value the same way. In Python, `dict.get` returns `None` for both cases:

```python
status = activity.get("status")
previous_status = activity.get("previous_status")
review_date = activity.get("review_date")

if review_date is None:
    print("cleared, or saved with no end date")
```